**Q: Accepted values for `version` on a `"type": "custom"` entry in `container["skills"]`?**

A custom Agent Skill in a Messages API request takes two kinds of value. One is an auto-generated version ID such as `skver_01AbCdEfGhIjKlMnOpQrStUv`, which selects that specific version. In the Python SDK you get it as `new_version.id`, where `new_version` is the result of `client.skills.versions.create`. The other is the string `"latest"`, which always resolves to the most recent version.

```python
container = {
    "skills": [
        {
            "type": "custom",
            "skill_id": "skill_01AbCdEfGhIjKlMnOpQrStUv",
            "version": "skver_01AbCdEfGhIjKlMnOpQrStUv",
        }
    ]
}
```

Pin an ID in production. With `"latest"`, or with `version` omitted, an upload by anyone in the workspace immediately changes what your requests run.